**Before I write a parser: what fields come back when I fetch a plugin marketplace by ID?**

The Claude API's Get Plugin Marketplace endpoint (Plugins API, Claude Enterprise only) returns a `PluginMarketplace` object. An example 200 response looks like this:

```json
{
  "id": "marketplace_01HxQ3v9KpZ2mTn8RwLc4Ys7",
  "created_at": "2026-03-14T09:26:53.589793Z",
  "default_installation_preference": "auto_install",
  "last_sync_ended_at": "2026-03-14T09:26:53.589793Z",
  "last_sync_read_sha": "9fceb02d0ae598e95dc970b74767f19372d61af8",
  "name": "engineering-tools",
  "owner": {
    "type": "organization"
  },
  "source": "directory",
  "sync_status": "success",
  "type": "plugin_marketplace"
}
```

That sample has ten top-level fields: `id`, `created_at`, `default_installation_preference`, `last_sync_ended_at`, `last_sync_read_sha`, `name`, `owner`, `source`, `sync_status` and `type`. Note that `owner` is a nested object with its own `type`, while the other nine hold strings in this example.